**Worked example: piloting the offline package on one Windows device**

Priya manages Claude Desktop on third-party (3P). Each of her Windows devices has one installed standard package with the same version as the offline package. She copies the offline `.msix` to each device and completes the six steps on one device first.

**Data check.** In an elevated session she opens both user profiles, including that of a user who isn't signed in. She looks for:

* `C:\Users\<user>\AppData\Local\Packages\Claude_pzs8sxrjxfjjc\LocalCache\Local\Claude-3p`
* `C:\Users\<user>\AppData\Local\Packages\Claude_pzs8sxrjxfjjc\LocalCache\Roaming\Claude-3p`

Had either folder existed for even one user, she would have left the package in place and contacted her Anthropic representative, because `Claude_pzs8sxrjxfjjc` can hold 3P conversations and settings. She finds neither, she can read both profiles, and the Windows build isn't below 22000. The 3P conversations and settings therefore stay in `C:\Users\<user>\AppData\Local\Claude-3p`, outside the folder that Windows can delete.

**Quit and back up.** The signed-in user exits Claude Desktop, and Priya confirms that no `claude` process is listed. Her backup includes the `LocalCache` folder, since `Claude_pzs8sxrjxfjjc` can hold data from Claude Desktop used outside 3P.

**Remove.** From the system account she would run Anthropic's Intune script `Uninstall-Claude.ps1`. She isn't on that account, so she repeats the process check and runs these commands with the `PackageFullName` that `Get-AppxPackage` listed:

```powershell
Get-AppxProvisionedPackage -Online | Where-Object DisplayName -eq 'Claude' | Remove-AppxProvisionedPackage -Online
Remove-AppxPackage -Package <PackageFullName> -AllUsers
```

**Provision and check.** `Get-AppxPackage -AllUsers -Name Claude` lists no package, so she provisions the offline package right away, with nobody signing in, signing out, or restarting in the meantime. A user without administrator rights then signs in and tests the app. Priya repeats the data check on each remaining device before removing its package.